The skeptic round in the gap inventory step of Anthropic's Claude Code Migration Kit puts two independent reviewers on each batch of inventory rows, the per-site translation answers. The kit's prompt, `prompts/02-gap-inventory.md`, acknowledges that two reviewers per batch double the spend. It also reports what that bought in Run 1, as recorded in RUN-NOTES: the round found seven evidence defects in twenty rows that had otherwise been confirmed.